**Adapting a hosted Skills example for self-hosting**

An example from Anthropic's hosted Skills guide that refers to a prebuilt skill has to change before it runs on a self-hosted Claude Managed Agents server, because such a server doesn't offer those prebuilt skills. To make the change, package the skill yourself. Put all of its files under a single top-level folder, so that a skill named `my-skill` has its `SKILL.md` at `my-skill/SKILL.md`. Then upload the folder's contents in that layout as a custom skill.